An item that would sit near the top on exposure and complexity, yet whose trace from an entry point cannot be finished, calls for the user's input. Since unproven items are left out of all counts, such a path would be missing from the numbers. Pausing to ask the user in this case is one of the instructions given to Claude by the Early Reachability Audit in the Claude Security plugin for Claude Code.